**`ValueError` when building the Python client after upgrading to v2**

*This line was fine on v1 of the `anthropic` package and now fails. Why?*

```python
client = Anthropic(api_key=key, auth_token=token)
```

Python SDK v2, which uses Claude API version `2026-10-21`, allows one credential per client. It can be `api_key`, `auth_token`, `credentials`, `config` or `profile`. Give two or more to the constructor, or to a single `copy()` or `with_options()` call, and you get `ValueError`. An argument set to `None` isn't counted.

v1 was looser. It sent your key and token in separate headers, and it complained only when two of `credentials`, `config` and `profile` were combined, with a `TypeError`. Drop one argument from your line, and update any handler that caught `TypeError` for this conflict.